**Getting thinking to work after moving to Claude 4.7 or newer**

A developer who points an existing extended thinking request at a Claude 4.7 or later model gets HTTP 400 from the Claude API, with error type `invalid_request_error` and the text `"thinking.type.enabled" is not supported for this model. Use "thinking.type.adaptive" and "output_config.effort" to control thinking behavior.` The cause is `thinking: {"type": "enabled"}`, which none of these models accept. Switching to adaptive thinking resolves it:

```json
{"thinking": {"type": "adaptive"}}
```